An operations engineer is filling in the deployment settings for a C# chatbot on a ferry company's booking site. She did not write the code, and she needs the exact variable names that feed the Claude connection and to know which ones can stay blank.

In the Anthropic C# SDK, three `AnthropicClient` properties set the credential and the base URL, and each has a matching environment variable. `ApiKey` corresponds to `ANTHROPIC_API_KEY` and has no default. `AuthToken` corresponds to `ANTHROPIC_AUTH_TOKEN`, also without a default. `BaseUrl` corresponds to `ANTHROPIC_BASE_URL` and defaults to `"https://api.anthropic.com"`.

Because the chatbot uses an API key and the standard address, she sets `ANTHROPIC_API_KEY` and leaves `ANTHROPIC_BASE_URL` unset. The developers' code then picks up the key through the no-argument constructor:

```csharp
AnthropicClient client = new();
```